**Storage window and project threads (Claude Desktop on 3P)**

The **Storage** window in Claude Desktop on third-party (3P) 20.10192.0 or later takes an extra step for project threads where project chats are on. Before deleting a thread to free disk space, it copies the files that Claude made in that thread to the project's folder. If the window can't copy the files, it keeps the thread.